Greater skill at reasoning or planning earns a model no extra authority at Balyasny Asset Management. A model there is limited to whichever tools and data sources have been approved for the particular user and task, it has no way to expand its own access, and people keep both investment judgment and accountability. For this reason, Chief AI Officer Charlie Flanagan said in September 2026, the firm's security stayed fundamentally the same when it adopted Claude Fable 5.